**What is Claude Security, in a nutshell?**

Claude Security is an Anthropic product for finding and fixing vulnerabilities in code. It works in three stages. First it scans a codebase with the model Claude Mythos 5.1. Next it validates what the scan turned up. Finally it suggests patches, which the team reviews and approves. Anthropic sums up the product as going "from scan to fix." On availability, Claude Security is in public beta, and it is offered to Claude Enterprise customers.